**Recipe: rank your API keys by cost in one request**

An administrator of a Claude Console organization wants one line per API key showing what it cost over two weeks. Claude Platform's Usage and Cost Analytics API (beta) offers two endpoints: `GET /v1/organizations/analytics/usage` counts tokens and requests, and `GET /v1/organizations/analytics/cost` reports USD. Both break history down by dimensions such as `model`, `workspace_id`, `api_key_id`, `service_tier`, `product` and `actor`. This question is about money, so it goes to `/cost`.

```bash
curl --globoff \
  "https://api.anthropic.com/v1/organizations/analytics/cost?starting_at=$START&ending_at=$END&group_by[]=api_key_id&limit=100" \
  -H "x-api-key: $ANTHROPIC_API_KEY" \
  -H "anthropic-beta: analytics-usage-cost-2026-08-24"
```

`$ANTHROPIC_API_KEY` holds an Admin API key. The `--globoff` flag lets curl pass the `[]` in `group_by[]`, and the beta header belongs on every curl request. An SDK or `ant` would add that header and retrieve further pages without help; in Ruby the paging call is `auto_paging_each`, and in PHP it is `pagingEachItem()`.

The request omits `time_bucket_width` on purpose. That parameter has no default, and without it every combination of grouped values becomes one row covering the full range: here, one row per key. Setting it to `1m`, `1h` or `1d` would cut the range into time buckets and would make `ending_at` mandatory.

Rows are ranked by `order_by`, largest first. `order_by=time` is for bucketed requests, where it lists the newest bucket first (`order=asc` reverses that) and leaves out empty buckets.

`limit` is a row count. It defaults to 20 and tops out at 1,000, so an organization with 60 active keys would see only part of the list on a default first page. Extra rows from a `cost_type` or `token_type` split are not counted against it.

Each row's `amount` and `list_amount` are decimal strings in cents, so `"4200"` means $42. `amount` reflects discounts but not credits, while `list_amount` is the list price.